Type and use are two separate requirements for your own certificate authority (CA) on a Claude Enterprise MCP tunnel. The type requirement calls for a private, self-signed root. The use requirement says that the CA is dedicated to the tunnel. Two kinds of CA fail the type requirement: an intermediate CA and a publicly trusted root. A private root that also serves other purposes has the right type but misses the use requirement.